Refused `content` needs an ordered cleanup before a Claude API retry sends it back to continue the response with a fallback credit token (beta).

1. Remove each client `tool_use` block that has no `tool_result`.
2. Remove a `fallback` block from an earlier server-side fallback. Keeping it requires sending a `server-side-fallback` beta, which the block depends on.
3. If a `text` block is last, strip the whitespace at its end.